The vendor link for Anthropic's Verification Portal is the starting point for a company that uses Claude inside a software vendor's product and has been asked by that vendor to apply for zero data retention or Enterprise Frontier Safeguards (EFS, in beta). It opens the portal, Anthropic's site for applying to programs, and it lasts about an hour. An applicant who is still collecting details from legal, finance and security teams should request a new link from the vendor once ready to apply.